**Reviewing code that inspects Claude API error text**

Suppose a pull request decides whether a Claude API call failed authentication by looking for certain words inside the error message. That check is string matching, and it is the wrong tool. The Anthropic SDK has already classified the failure by HTTP status, with one specific exception class per status code. The reviewer should ask for the typed exception class instead. For a 401, that class is `AuthenticationError` in the Python, TypeScript and Ruby SDKs, `UnauthorizedException` in Java, `AnthropicUnauthorizedException` in C# and `AuthenticationException` in PHP.